**Q: The Highspot plugin for Claude is a standalone product from an independent company, correct? I assumed it had no parent.**

No. The plugin's full name in the Claude marketplace is Highspot by Seismic, and its listing says that it is part of Seismic. The exact sentence, which closes the plugin's description, is "Part of Seismic, the Go-To-Market Performance company." The label "the Go-To-Market Performance company" is the listing's own way of describing Seismic. The Seismic name also appears each time the listing refers to the product, including the title and the line about embedding "Highspot by Seismic tools, insights, and agents" in sellers' AI workflows.